# Questions and answers: reading a Claude Managed Agents webhook payload

These answers cover Claude Managed Agents webhooks, in beta on the Claude API and Claude Platform on AWS (beta header `managed-agents-2026-04-01`).

**Does the payload shape depend on the event type?**
No. All events share one structure:

```json
{
  "type": "event",
  "id": "whe_9d5c1f7e...",
  "created_at": "2026-03-18T14:05:22Z",
  "data": {
    "type": "session.status_idled",
    "id": "sesn_01XYZ...",
    "organization_id": "8a3d2f1e-...",
    "workspace_id": "c7b0e4d9-..."
  }
}
```

**Which field should the handler branch on?**
Branch on `data.type`, then fetch the resource named by `data.id`. In the Python SDK:

```python
if event.data.type == "session.status_idled":
    session = client.beta.sessions.retrieve(event.data.id)
```

**What should the server return?**
Any `2xx` acknowledges the event. A `3xx` disables the endpoint immediately, and other failures lead to retries.

**Which clock tells when the event happened?**
Read `created_at` (`createdAt` in Java and PHP, `CreatedAt` in C# and Go). The `webhook-timestamp` header marks when a delivery attempt was signed. It is regenerated for each retry so that the SDK's freshness check accepts it.

**Is there always something to fetch?**
No. Consider a memory store, the resource that holds memories and memory versions. After `memory_store.deleted` the object is gone, and the event is final. The deletion cascades to the store's memories and versions, which emit no webhook events of their own. This event also fires when the deleted store was already archived.

**Why did `memory_store.created` arrive for a store I didn't create?**
It also fires when an Anthropic-operated process clones one of your existing stores.

**Why did archiving a store twice produce only one event?**
Re-archiving an already-archived store emits nothing, so there is no second `memory_store.archived`.